**Q: An upgrade of self-hosted Claude Managed Agents misbehaves and I still have the old Compose directory. We changed the agent identity key since then. Can I just start from that directory?**

Inspect it first. On a rollback, the old release starts from its old Compose directory, or from its old values files, and those can hold or name an earlier signing key, including one that leaked.

If they do, two fixes come before the rollback:

- Replace the earlier key with the key in use and its files.
- Make `published_key_files` match the settings in use. The old list can return a leaked key to your key set, the public keys that MCP servers and gateways use to check agent tokens.